**Q: I run a small website and have two worries. I think someone using Anthropic's products is infringing my copyright, and I'd like to know if I can keep Anthropic's crawler off my site. Is there guidance?**

Each concern has its own article in the Anthropic Privacy Center at privacy.claude.com. To report suspected infringement by a user, read "I think a user is infringing my copyright. How do I report it?" For crawling, read "Does Anthropic crawl data from the web, and how can site owners block the crawler?", which addresses whether crawling happens and how to block it. Both are filed under the Commercial Customers collection, labeled for the API, the Console, and the Team and Enterprise plans.